Sometimes the arguments Claude passed to a tool are as stale as what the tool returned, for instance the full text of a file handed to a write tool many turns ago. Context editing on the Claude API, a beta enabled with `context-management-2025-06-27`, can prune both. In `context_management.edits`, the tool-result strategy takes one optional flag that also clears the `tool_use` parameters, and that flag is `clear_tool_inputs`:

```json
{"type": "clear_tool_uses_20250919", "clear_tool_inputs": true}
```

On Claude Opus 5.6 and Claude Sonnet 5.6, result clearing comes unannounced: verify timely saves to memory, or list the tool in `exclude_tools`.